**Q: What does the design-critique skill in anthropics/knowledge-work-plugins actually look at, and in what order?**

The skill, which belongs to Anthropic's Design plugin, lays out a critique framework with five numbered dimensions:

1. First Impression (2 seconds)
2. Usability
3. Visual Hierarchy
4. Consistency
5. Accessibility

The framework opens with the immediate reaction to the design, such as what draws the eye first. It moves on to whether the user can accomplish their goal, then to reading order and emphasis, and then to whether the design follows the design system. Accessibility comes last and includes items such as color contrast ratios and touch target sizes.